A sales engineer preparing to meet a very large corporate customer expects to be asked why a software vendor would pick one AI supplier over another for reasons other than test scores. Postman's decision is a usable example. Anthropic's case study says that, beyond raw performance, Postman chose Claude for trust and fit: Anthropic's approach to information usage and organizational governance aligned with what Postman's customers expect.

The path of adoption mattered too, since Postman's products are often introduced by individual developers before expanding to enterprise-wide deployment. Postman CEO Abhinav Asthana put it this way: "The fact that Claude is available through Amazon Bedrock and that Anthropic has a mature enterprise governance story matters a lot when we're talking to Fortune 500 teams."